**Limits of the `reach` field**

`reach`, the Claude Enterprise Plugins API summary of how far a plugin version extends, does not guarantee low risk. A `null` value means unclassified and should not be read as `contained`. It can appear on a version stored before components were recorded, or on one where a skill's `SKILL.md` or a command file could not be read. Under today's rules a version with such an unreadable file is never `contained`. The server normally works the value out at storage time under the rules then in force, so older versions can understate their reach.